The ip-legal plugin's cold-start-interview skill (anthropics/claude-for-legal) gives Claude a procedure for documents a user shares. Claude reads each one and extracts the positions in it: approval thresholds, enforcement triggers, open source acceptable-use rules and clause defaults. It then checks every question in Part 4 (enforcement posture) and Part 5 (escalation), does not re-ask those already answered, and confirms ambiguous ones. The documents are recorded under a `Seed documents reviewed` subsection of `## IP practice profile` so the user can see what the skill extracted from.